The 5-minute duration and the 1-hour duration are the two lifetimes of Claude's prompt cache, the feature that reuses a prompt prefix from a recent request. The 5-minute duration is the default, and every use of the cached content refreshes it at no extra cost. The 1-hour duration keeps the cache longer, and its cache write price is higher than that of the default.